The assets component of WP Repo Standard, a plugin in the Claude marketplace, handles a WordPress plugin's directory images. It either makes them or refreshes them in `.wordpress-org/`. According to the plugin's listing, the images are the icon, the banner and the screenshots that match the captions in `readme.txt`, and assets produces them from a local site and headless Chrome.